A cloud operations manager blocked Claude Code's experimental scripted tool calls through server-managed settings. A week later he sees an engineer using the feature anyway, connected through Amazon Bedrock from her own shell.

The block never reached her. A user who sets a provider variable such as `CLAUDE_CODE_USE_BEDROCK` in the shell or in user settings can start Code Mode without receiving server-managed settings. Code Mode, in which Claude writes JavaScript that makes several tool calls in one step, works with cloud providers from v2.1.331. When users can connect through a cloud provider, the block should be deployed through MDM or a managed settings file:

```json
{
  "env": {
    "CLAUDE_CODE_EXPERIMENTAL_CODE_MODE": "0"
  }
}
```

If such a policy already exists, the variable goes into its current `env` block.